**The helper script method and model discovery**

The helper script method, in which an organization's own tooling gets Google access tokens, is the only authentication method where Claude Desktop on 3P (third-party inference) finds the models for Claude Models on Google Cloud (Anthropic managed) by itself. The other three methods are in-app Google sign-in, gcloud sign-in and a credentials file, and with each of them the administrator lists the models.